Two siblings run a bakery. Lena only asks Claude short questions about supplier emails, while Tom keeps months of expansion planning in the area meant for larger jobs. News that the two areas were being combined left her fearing a new interface to learn and him fearing lost work.

Anthropic addressed both groups on September 16, 2026, when it announced that Claude Cowork, the separate place for bigger work, was merging with chat. People who mostly use chat, like Lena, do not have to do anything different; Anthropic suggested trying the next report or deck when they want to hand over something bigger. For Cowork users like Tom, it said everything is where they left it: chats, projects, artifacts, connectors, and skills. He opens the app and picks up where he left off.